The `page` / `next_page` cursor scheme is how most list endpoints of Claude Managed Agents (beta) split their results. A request may carry `limit`, the maximum number of items to return on one page, and `page`, a cursor that identifies which page to fetch. The cursor is opaque: it is a value copied from an earlier response, taken from either its `next_page` or its `prev_page` field. A first request has no earlier response to copy from, so it leaves `page` out.

```
GET /v1/sessions?limit=20
GET /v1/sessions?limit=20&page=<next_page from the first response>
```